Maliq Lawrence, Product Manager at the accounting firm Armanino, described how the firm's audit document request tool works with Claude. Armanino supplies a small prompt, and Claude returns a personalized text about three to four sentences long. According to Lawrence, that text delivers exactly what the firm needs from the client to fulfill the request. Anthropic's case study mentions the Claude 3 model family in connection with Armanino's choice of Claude.